**Where the barrier against other organizations' tokens lives**

Keeping strangers out is a configuration task whenever your identity provider, like Google or GitHub Actions, signs all customers' tokens under one issuer URL. On a self-hosted Claude Managed Agents server that uses the built-in roles, the barrier is the issuer entry's `roles` list. It should hold nothing but quoted values belonging to your callers, free of the characters `*` and `?`, and the entry should have no `default_role`. A server whose built-in roles were replaced by your own authorization service skips that list, which makes the service responsible for turning outsiders away.